# Pings as a data channel: a textbook passage

Network policies restrict sandbox traffic in self-hosted Claude Managed Agents on Kubernetes only as far as the network plugin enforces them. Certain plugins, kube-router in k3s among them, let pings bypass policies. Code in a sandbox, the pod that runs an agent's tools, can then place data in a ping to any address, under every `egress.mode`. Even `closed` mode, which blocks internet access, leaves exits, such as code storing data on your server with a key or token that it brought. The ping check therefore precedes real work, alongside keeping sandboxes off cluster DNS and reviewing the limits listed in the release archive's documentation.

The test uses two running sandbox pods in which no session has run a command. Two sessions of an agent with no tools, each sent a message, will supply them.

```bash
kubectl -n cma get pods -l anthropic.com/role=sandbox -o wide
kubectl -n cma exec <first-pod-name> -c worker -- ping -c 2 -W 2 <second-pod-address>
```

A report of `100% packet loss` is the only pass. Any other error proves nothing and must be fixed before a retest. A reply calls for these rules on each sandbox node, reapplied at every boot:

```bash
iptables -w -t mangle -I PREROUTING 1 -i veth+ -p icmp --icmp-type echo-request -j DROP
ip6tables -w -t mangle -I PREROUTING 1 -i veth+ -p ipv6-icmp --icmpv6-type echo-request -j DROP
```

Here `veth` stands for the prefix of the pods' interfaces, which `ip link` shows. Interfaces with a `master`, such as `cni0` on k3s, take that name instead of `veth+`. A repeated ping should then report `100% packet loss`.